A trial run of Claude Code through an LLM gateway should mirror the planned fleet-wide configuration and leave the administrator's machine unchanged afterward. Variables entered at a terminal prompt meet both needs, since they disappear when that terminal closes; a `.env` or settings file is the wrong place for this test. The variables are the gateway address and the developer key the gateway issued, written in PowerShell as:

```powershell
$env:ANTHROPIC_BASE_URL = "https://llm-gateway.example.com"
$env:ANTHROPIC_AUTH_TOKEN = "<developer-key>"
```

Run this test before handing out any configuration. When the gateway looks for keys in `x-api-key`, the second variable becomes `ANTHROPIC_API_KEY`.